The design doc is still blank at a mobile puzzle studio, where a security engineer plans to forward Claude organization events into the tool that already gathers the studio's other security logs. That tool is a SIEM, and the events come from the Compliance API's Activity Feed.

Designing a Compliance API integration comes down to three decisions, which make good headings for the doc:

1. **Feed-consumption pattern:** how the service will consume the Activity Feed.
2. **SIEM correlation:** how Claude events will be correlated in the SIEM.
3. **Retention approach:** how the studio will retain what it retrieves.

One more input is worth listing: changes on the Security posture page can also be brought into a SIEM and other security tools through the Compliance API. Reading the feed at `GET /v1/compliance/activities` requires a key with the `read:compliance_activities` scope.